The Polywhaler plugin for Claude, which supplies data on large Polymarket and Kalshi trades, has one account requirement: a Polywhaler account on the Quant plan. Usage is metered against that account's daily API quota. Each tool call counts as one request, so a question that leads Claude to call three of the plugin's tools uses three requests from the day's quota.